**Capacity planning for Claude Enterprise MCP tunnels: which limits will I see in claude.ai as an Owner, and what's risky about freeing space?**

Two limit messages appear there: **Limit of 10 tunnels reached** and **Limit of 2 certificates reached**. In both cases, make room together with the person who runs the tunnel stack.

For tunnels, remove one that you don't use, or ask your Anthropic account team about the limit. Removing a tunnel archives it, and archiving is permanent.

For certificates, revoke an unused one. When a certificate authority (CA) is revoked, requests fail immediately on any install that still uses it. They keep failing until an Owner adds that CA again or you replace it, so confirm that it's unused before you revoke.